**`event_deltas` on thread streams (Claude Managed Agents)**

`event_deltas` is a streaming parameter in the Claude Managed Agents API that the session-level stream and each session thread's stream both accept. Passed on the stream of a subagent's thread, it previews that subagent's text in real time as it is generated. The feature is called per-thread delta streaming. It uses the `managed-agents-2026-04-01` beta header, and in the Anthropic Python SDK it needs `anthropic>=0.118.0`.